Two apps, one podcast studio: a research agent built on the Claude Agent SDK, and a show-notes chat tool whose backend stores the conversation and rebuilds each request by hand. Before adopting Claude Fable 5.2, the studio asks which app could break if old turns get altered.

The hand-built one needs checking. The history-editing check applies when an application's own code assembles the `messages` array; nothing changes for requests built by the Claude Agent SDK, Claude Managed Agents, Claude Code or claude.ai.

Claude Fable 5.2 returns a 400 error when a request fails the prefix check, which tests whether the `system` prompt, `tools` or any earlier message before a thinking block has changed. The message says `The block is bound to a different conversation`. To learn whether the backend edits history, the studio runs the test in the prefix check section of the Claude Fable 5.2 and Claude Mythos 5.2 migration guide.